N26 started working with Claude in 2024. Within the first year, the digital bank had integrated Claude into more than 15 internal applications, and its AI initiatives grew fivefold, according to Anthropic's customer story about the company. These deployments span the full customer service lifecycle and work toward N26's goal of 70% automation in targeted areas.